**Q: I'd like to confirm that our new setup can talk to the Claude API, but I'd rather not write a request from scratch and wonder whether I built it wrong. Is there a sample somewhere I can go by?**

There is. Anthropic's Getting started documentation contains an example request, and you can refer to it when making a test request to check connectivity to the Claude API. You'll need to send it with a valid API key, which you create after logging in to your Claude Console account. After the request goes out, verify that it succeeded; the response status code, the response body, and any error messages are all things you can examine.